**Q: I'm fairly new to elliptic curves and my tooling lists dozens of them. Can I use whichever looks good for the certificates on our MCP tunnel in Claude Enterprise?**

Only three are allowed: P-256, P-384, and P-521, each used as a named curve. Note that the last number is 521, not 512.

The same list applies in both places where your own certificates for a Claude Enterprise MCP tunnel can use ECDSA. One is the key of your certificate authority (CA). The other is the key of a server certificate that you issue. Any curve outside the list misses the requirement. If you're creating a new CA and want a single answer, choose ECDSA P-384.